**I assumed warming Claude's prompt cache meant sending a tiny "ping" message. Won't that add junk turns to my conversation?**

You don't write a new message at all. A keep-alive request, also called a pre-warming request, is a replay of the previous Messages API request with two edits: `max_tokens` becomes 0, and `stream` is removed if it was set. The prefix must stay identical, byte for byte.

Sending it renews the lifetime of the 5-minute cache entry. Claude returns no output, and the bill is little more than the cache read, whose price depends on the model. Resend the original headers too. The API rejects `max_tokens: 0` alongside `thinking.type: "enabled"`, structured outputs, a forced tool choice, or the top-level `compaction` parameter.